**Is it true I'm not supposed to write "you" in a Claude Code plugin skill at all?**

Yes. The skill-development skill in Anthropic's plugin-dev toolkit says not to use second person anywhere in a skill, and it counts second-person writing among the common mistakes. Instructions belong in imperative form, with the verb first. It marks these lines as bad:

```markdown
You should start by reading the configuration file.
You need to validate the input.
You can use the grep tool to search.
```

Its rewrites are direct instructions:

```markdown
Start by reading the configuration file.
Validate the input before processing.
Use the grep tool to search for patterns.
```